**Placement of the `tool_addition` block for `wait`**

`tool_addition` with a `tool_reference` reverses a `tool_removal` of the async wait tool in the Claude Messages API. The block goes in a `system` message that closes `messages`, following the last `user` message:

```json
{
  "role": "system",
  "content": [
    {
      "type": "tool_addition",
      "tool": { "type": "tool_reference", "name": "wait" }
    }
  ]
}
```

Leave the wait tool's entry in `tools` untouched. The reference points to that entry, and this block type has no way to define the wait tool.